Typing a Claude Managed Agents (beta) event handler in TypeScript depends on which way the event travels. An outgoing event is a `BetaManagedAgentsEventParams`, and a streamed incoming event is a `BetaManagedAgentsStreamSessionEvents`. To hold the agent's tool calls, use `BetaManagedAgentsAgentCustomToolUseEvent` for custom tools, `BetaManagedAgentsAgentMCPToolUseEvent` for MCP tools and `BetaManagedAgentsAgentToolUseEvent` for `agent.tool_use` events. All five names live under `Anthropic.Beta.Sessions`.

```typescript
type Outgoing = Anthropic.Beta.Sessions.BetaManagedAgentsEventParams;
type Incoming = Anthropic.Beta.Sessions.BetaManagedAgentsStreamSessionEvents;
```